**Pointing an `ant` command at a workspace**

*Question:* New here, sorry if this is basic. How do I tell the `ant` CLI which workspace a request is for? Someone mentioned a header, but I don't know how to send one.

*Answer:* A flag sets that header for you. Version 1.13.0 of Anthropic's `ant` CLI (anthropics/anthropic-cli), released on 2026-06-30, added `--workspace-id`, which sets the `anthropic-workspace-id` header. It was added as a global flag rather than as an option of one command. The pair to remember is:

```
flag:    --workspace-id
header:  anthropic-workspace-id
```

Version 1.12.0 and earlier predate the flag, so upgrade if your installed CLI is older than 1.13.0.